Rafael built a dashboard of admin changes to Claude plugin settings. Some rows show an empty "new setting" column, and a manager has filed that as a bug.

Those rows come from `plugin_installation_preference_updated` activities in the Compliance API activity feed (`GET /v1/compliance/activities`), which record an org admin changing a plugin's installation preference. Two fields have to be read together. `action` describes what was done, for example `deleted` when an override was cleared. `installation_preference` holds the new value, but it is set only when the action is an update. For delete actions it is null:

```json
{"action": "deleted", "installation_preference": null}
```

That excerpt describes a cleared override, which has no new value to display. Rafael changes the dashboard to check `action` first and print "override cleared" for `deleted`. Since `action` is itself optional and nullable, he adds a default label too.